Priya leads a platform team at a freight company. Her on-call engineers spend the first stretch of every incident working out what broke, and she wants a starting diagnosis in the chat before anyone digs in, without handing decisions to software.

Anthropic's On-Call Kit, published on GitHub as anthropics/oncall-kit under the Apache-2.0 license (copyright 2026 Anthropic PBC), is built around that arrangement. It puts Claude in a team's Slack incident channel. When an alert fires, Claude investigates and posts a first-pass diagnosis with a link behind every claim. A human decides what to do. Claude then watches the fix land and writes down what was learned, so the next incident starts smarter.

Priya should weigh one warning before adopting it: the README labels the repository "Reference implementation. Not maintained and not accepting contributions."